A farm manager has just brought on seasonal workers and would like Claude to put together an onboarding tracker that includes each person's passport scan and the details from their hiring paperwork. Anthropic's small-business plugin leaves those items out. Its shared personal-data file, small-business/shared/personal-data.md, says that government ID and passport images or numbers, and anything from an I-9, are never reproduced in any output. The rule covers both forms of an ID, the picture and the number, and for the I-9 it covers everything on the form. Her tracker counts as an output whether it is a spreadsheet, a Notion page or an HTML artifact. The file's stated reason for its rules is that connected systems such as payroll and HR return more about a person than any deliverable needs.